The actvox-html-page skill is one of four skills in the ActVox plugin for Claude. It applies when a user wants an interactive chart, calculator, dashboard, comparison or other HTML block placed on a page in an ActVox workspace. The skill builds one self-contained interactive_html block for the request and then checks that the block renders.